Docfarm's Claude marketplace listing names four audiences for the document hosting plugin. Founders share pitch decks and investor updates while tracking which page gets the most or least attention. Sales teams share presentations and RFP (request for proposal) responses with global enterprise clients. Consultants co-edit findings with global teams and rebuild old decks into mobile-responsive pages. Agencies and creators distribute media kits, templates, pitches and help docs through a single permanent link.